Claude Mythos 5.1 can be described in one phrase: Claude Fable 5.1 for verified organizations. Both names refer to the same model, and their specifications and pricing match. For Claude Mythos 5.1 those values include a 1M-token context window, a 128K-token max output, and base prices of $10 for input and $50 for output per million tokens. Only organizations verified through Anthropic's verification programs can use the Mythos version.